**`processing_status` of a Message Batch**

`processing_status` reports whether a Message Batch, a group of Claude API requests sent together, is still running. It starts as `in_progress` and changes to `ended` when every request has finished. The field matters because `client.messages.batches.create()` in the Python SDK returns right away, before Claude has answered any requests. With `client` as an Anthropic client and `requests` as the list of batch requests:

```python
batch = client.messages.batches.create(requests=requests)
# processing_status starts as in_progress
print(batch.processing_status)
```